**Fetching a flagged message in Python**

You have a Safety Case from Anthropic, its `transcripts` entry shows the `item_id` `msg_01XFDUDYJgAACzvnptvVoYEL`, and you want to see that message. With the Anthropic Python SDK and the beta Safety Cases API, create a client, pass the ID, and print what comes back:

```python
client = anthropic.Anthropic()
item = client.beta.compliance.review.items.retrieve("msg_01XFDUDYJgAACzvnptvVoYEL")
print(item.to_json())
```

On Claude Platform, the client here gets its `flagged_messages:read` token from your sign-in or federation settings. The call doing the read is `retrieve`, under `client.beta.compliance.review.items`.